To let people sign in both from a browser console and from a shell, the administrator of a self-hosted Claude Managed Agents server relies on a single registration in the OpenID Connect (OIDC) identity provider. That registration is the terminal login application, whose ID goes in the `login_client_id` field of the provider's entry under `auth.issuers`. The server's console authenticates people through the same application, and completing the console's separate sign-in setup is the step that remains.